**Q: `/status` in Claude Code shows my claude.ai account under `Login method`. We have an LLM gateway at work. Does that mean I'm not using the gateway key?**

That depends on the other lines of the **Status** tab. Look for `Auth token` or `API key`. When one of those lines names `ANTHROPIC_AUTH_TOKEN`, `ANTHROPIC_API_KEY`, or an `apiKeyHelper`, a credential for the gateway (your organization's proxy to the model provider) is active.

The combination that needs action is a `Login method` line naming a claude.ai account with no other line showing your gateway credential. You then have to set the credential yourself: `ANTHROPIC_AUTH_TOKEN` for a bearer token, `ANTHROPIC_API_KEY` for an API key, or an `apiKeyHelper` for a credential that rotates or comes from a vault.